Bands book rehearsal rooms through studios that use Elif's Claude-powered scheduling helper. One studio logs in as "basement_b", while its signed contract reads "Harbor Sound Studios LLC". She needs to pick which to pass along when registering the studio with Anthropic.

The registration is a Claude Platform user profile, the record for one end customer. Its optional `name` field takes the end customer's real-world name, and for a company that means the legal name, if you know it. The login handle doesn't qualify. In the Python SDK:

```python
client = anthropic.Anthropic()

profile = client.user_profiles.create(
    name="Harbor Sound Studios LLC",
    external_user_details={"reference_id": "studio-208"},
)
```

When a name can't be shared, the request leaves out `name` and sends `external_user_details.name_hash` instead. The developer computes that hash with a function of their choice, using the same function and the same case and whitespace handling for every profile.